For the authoritative schema of a Zoom Team Chat or Chatbot API call, the place to look is Zoom's official REST reference. That advice comes from a deliberately brief pointer document, which opens by saying: "This doc is intentionally lightweight; prefer the official REST reference for the authoritative schema." The document is `api-reference.md`, part of the team-chat skill in the partner-built Zoom plugin for Claude, published in the `anthropics/knowledge-work-plugins` repository on GitHub.